**Q: What do I need installed before starting Claude's MCP server quickstart?**

The quickstart "Build your first MCP server for Claude", in which you write a JavaScript program that gives Claude a tool to call, has four prerequisites:

- **Node.js 18 or later.** Check your version with the command below. The steps were verified with Node.js 22.
- **npm.** It is included with Node.js.
- **Claude Code, installed and signed in.** This is Anthropic's command-line coding tool, used in the last part to connect to the server and call the tool. Signing in matters because `claude -p` needs a signed-in account to send the prompt.
- **Two terminal windows.** One keeps the server running while you run commands in the other.

```bash
node --version
```